**I assumed Claude Code merges hooks from every enabled plugin. If two of my plugins have the same name in their manifests, won't both sets run?**

They won't, because Claude Code hands out hooks per manifest name. For any given name, a single plugin registers the hooks defined in its `hooks/hooks.json` file, and a single plugin loads a hooks module. If you have two enabled plugins from different marketplaces whose manifests both say `"name": "hello-plugin"`, one of them gets its hooks and the other copy's hooks are left out. This holds even though `/plugin` shows both copies as enabled, so don't expect the two sets to be combined.